**Q: We run a night shift that goes past midnight. Can that really skew a comparison between shifts?**

It can. The time-alignment reference of the `root-cause-capa` skill, in the Claude for Manufacturing plugin, explains that a cross-midnight shift belongs to one production day. Which day it belongs to is a per-plant rule captured by the `onboarding` skill.

With the wrong rule, clustering by shift silently inverts. Night-shift events land on the wrong day, and the pattern check reports a difference between shifts that is really a difference in bookkeeping. The reference places shift boundaries alongside time alignment as the highest-risk correctness issue in the whole plugin.